**Q: GPL code in firmware: fix the compliance after launch?**

No. The `oss-review` skill in Anthropic's claude-for-legal repository (ip-legal plugin) says to plan for it "before shipping, not after." The skill's embedded / firmware deployment model covers software shipped in hardware or as closed-system firmware, and it notes that GPL is especially hard to comply with in that setting. It lists what compliance involves there: source disclosure, a reproducible build, and in some cases installation information. GPL-2.0 and GPL-3.0 fall in the skill's strong copyleft category, and anything classified as strong copyleft goes to an attorney before the dependency ships.